**Where to apply system prompt and tool changes when moving to Claude Sonnet 5.6**

Some migration steps modify a system prompt or a set of tools. If you are moving Messages API code from Claude Sonnet 5.5 or Claude Haiku 5.5 to Claude Sonnet 5.6, make those modifications in new conversations. More broadly, three things need to be left as they were in an ongoing conversation: the earlier turns, the system prompt, and the tools. That holds for any starting model whenever your code returns thinking blocks to Claude Sonnet 5.6.